An operations engineer has a single alert, "Claude call failed", and each time it fires she digs through logs to learn whether it was a rate limit, a network problem, or a cut-off stream.

The `error.type` attribute on the Anthropic SDK's OpenTelemetry request spans separates these cases. It is a string, and its value depends on how the call failed:

- The call's error type, for example `rate_limit_error`.
- The HTTP status code, for example `502`, when the error response doesn't have an error type.
- `connection_error`, `client_timeout_error`, or `client_error` when the call failed in the SDK.
- `api_error` when the server ended a Messages API stream early.

She splits the alert by this attribute. Her rules have to accept both names and status codes, since a value such as `502` arrives in the same attribute as `rate_limit_error`.